**Worked example: one slow request under SEP-1699**

This trace follows a single JSON-RPC request over the Model Context Protocol (MCP) Streamable HTTP transport, using the design accepted in SEP-1699 (created 2025-10-22). The server replies on a server-sent events (SSE) stream, and the result takes a long time to compute. The event ID `1` is only an illustrative value.

**The stream opens.** Immediately, the server sends an event with `id` set to `1` and `data` set to an empty string. SEP-1699 makes this first event a MUST, because it primes the client to reconnect with `1` as the `Last-Event-ID`.

**The client receives the empty event.** It records `1` for `Last-Event-ID` and does nothing else with the event, so the event handler callback is not invoked. This is the handling that the SSE standard prescribes, and the standard explicitly allows `data` to be empty.

**The server closes the connection with the result unfinished.** Under the earlier wording this was discouraged: "The server SHOULD NOT close the SSE stream before sending the JSON-RPC response for the received JSON-RPC request". The replacement wording allows it, since ID `1` has been sent: "The server MAY close the connection before sending the JSON-RPC response if it has sent an SSE event with an event ID to the client".

**The client reconnects.** It handles the close as it would a network failure. If the server sent a `retry` field, as it SHOULD, the client MUST respect the indicated wait before reconnecting with `1` as the `Last-Event-ID`.

Later protocol changes are not reflected in SEP-1699, so the current MCP specification and its changelog take precedence over this trace.